**Troubleshooting: Claude on Amazon Bedrock ignores the previous question**

**Symptom.** A Python program asks Claude "What's 1+1?" through Amazon Bedrock and gets a correct reply. It then asks "And 3 more?" and the response makes no sense.

**Typical code.** Here `client` is the Bedrock client and `model_id` identifies the Claude model.

```python
client.converse(modelId=model_id, messages=[
    {"role": "user", "content": [{"text": "What's 1+1?"}]}
])
client.converse(modelId=model_id, messages=[
    {"role": "user", "content": [{"text": "And 3 more?"}]}
])
```

**Cause.** The two calls have no connection to each other. Neither Bedrock nor Claude keeps the messages you send or the responses it returns, so the first exchange is unavailable when the second request arrives. Claude receives "And 3 more?" as an isolated message and attempts an answer without knowing what the 3 should be added to.

**Fix.** Keep one list for the whole conversation and grow it turn by turn. Start empty, append the question, call the model, append its answer under the assistant role, append the follow-up, and send the full list again:

```python
def chat(messages):
    response = client.converse(modelId=model_id, messages=messages)
    return response["output"]["message"]["content"][0]["text"]

messages = []
messages.append({"role": "user", "content": [{"text": "What's 1+1?"}]})
answer = chat(messages)
messages.append({"role": "assistant", "content": [{"text": answer}]})
messages.append({"role": "user", "content": [{"text": "And 3 more?"}]})
answer = chat(messages)
```

**Check.** Print `messages` just before the second `chat` call. It should hold three entries: the original question, Claude's first answer and the follow-up. A list with a single entry means the history is still being dropped.